**Questions and answers about Phished in the Claude marketplace**

*Which Anthropic product is the Phished plugin for?*
Its marketplace description names Claude Code.

*What kinds of scripts come with it?*
There are three. According to the listing, Phished supplies risk-detection scripts, simulation scripts and reporting scripts.

*Does the plugin contain only scripts?*
No. The scripts are provided alongside the Phished MCP, so the plugin combines an MCP with a collection of scripts.

*Has Anthropic marked the plugin in any way?*
Yes. Phished is shown as "Anthropic verified" on its marketplace page.

*Where is the plugin listed?*
It appears among the plugins in the Claude marketplace, and its page is https://claude.com/marketplace/plugins/phished.

*Would it match a search for a Claude Code plugin with simulation scripts?*
It would, because simulation is one of the three script types that Phished lists for Claude Code. A search for reporting or risk-detection scripts would match it for the same reason.